**Q: I keep seeing "pulse day record" in the claude-for-manufacturing plugin. What is it, and who uses it?**

The pulse day record is a handoff contract, meaning a file that defines the shape of data one skill emits and something else consumes. It lives in the GitHub repository anthropics/claude-plugins-official, inside the claude-for-manufacturing plugin, at `shared/contracts/pulse-day-record.md`. The contract is at version 1 and belongs to chain 3, the morning plant pulse.

Step 3 of the `morning-plant-pulse` skill emits the record. On the consuming side, the Operations Command Center dashboard uses it for its trend panel and for its week-over-week movers. The next pulse run also reads the record back.